"Claude Code couldn't load your organization's settings" describes an error in which the session hasn't started. The organization's settings, including its server-managed settings, have to load first, and Claude Code couldn't load them. An example of the message, with the cause in parentheses:

```text
Claude Code couldn't reach Anthropic to load your organization's settings (could not connect). <Organization name> requires them before a session can start.
```